Someone who wants to draft a document for electronic signing, revise it, and pass it along to others without leaving Claude can do so through a plugin in the Claude marketplace. That plugin is Jotform Sign. Its listing names three core actions on e-sign documents, which are creating, sharing, and editing, and says they take place inside Claude itself.